A utility company's outage-report agent has run on Kubernetes since release 0.15.0, and its dashboards and scripts refer to objects by the names from that first install. The team wants to keep upgrading without those names changing underneath its tooling.

Self-hosted Claude Managed Agents releases 0.15.0 and earlier use the name `cma-onprem` where later releases use `cma-server`. For a deployment first installed on one of those earlier releases, this setting in the server values file preserves the objects' earlier names through every upgrade:

```yaml
earlierNames: true
```

Two names are outside its reach: the `cma-server` namespace and the `cma-server-image` image aren't affected by the setting. When the team follows a documented command that names an object such as the server's Deployment `cma-server`, it substitutes its own name, `cma-onprem`.